**Q: On Claude Max. No toggle needed to get skills from an MCP server, right?**

Right. On the Claude Max plan, skills from MCP servers are on by default, and there is no switch to set. The same holds for the Pro and Ultra plans. The feature, which the Claude changelog calls Skills over MCP, lets an MCP server you connect give Claude skills alongside its tools, where a skill is a set of instructions for doing a task well. Team and Enterprise plans were handled differently when the feature became generally available: it was off by default there, and the organization could turn it on.